A dashboard built to support a real business decision calls for a plan, a choice of KPIs and a specified report layout. For Google Data Studio or Looker Studio dashboards, the Claude marketplace plugin Data Studio Skills - Automations.app offers a skill that handles those three steps. It appears in the plugin as `data-studio-dashboard-brief`.